Running a just-released model through Claude Models on Google Cloud (Google managed) or Microsoft Foundry takes a settings edit on a self-hosted Claude Managed Agents server whose release predates that model. These two providers correspond to the `inference.provider` values `vertex` and `foundry`. The model has to be listed by hand, followed by a server restart, and the setting that holds it is `model_id_overrides`.